Before a Claude model observes an image sent through the beta Messages API, the server can transform it, and a request can configure this per image block. The setting is an object that pairs a condition (the key) with the chosen transformation (the value), and any condition not listed stays at its default. It goes in the block's optional `transformations` field. The block below passes `{}`, which is equivalent to not including the field at all:

```json
{
  "type": "image",
  "source": {"type": "url", "url": "https://example.com/photo.png"},
  "transformations": {}
}
```